A graduate in his first month on a research team has drafted a quarterly note whose opening pages describe the company's history and products, and all of its analysis comes from the press release. His mentor points him to the best-practices guide in the earnings-analysis skill, which belongs to the earnings-reviewer plugin in Anthropic's anthropics/financial-services repository.

The guide says an earnings update should be concise and stay focused on quarterly results. It warns against writing an initiation-length report, the comprehensive kind written when coverage begins, and says "Don't spend 3 pages explaining what the company does".

Two of its tips show what belongs in the draft instead. The update should acknowledge the earnings call by referencing management commentary, not just analyzing the press release. If similar companies have reported, it should also note relative performance.